**Q: The Chief of Staff agent in the agent-sdk-workshop drafts emails. What would a guardrail for something like board communications look like?**

The Chief of Staff breakout in Anthropic's agent-sdk-workshop suggests writing guardrails into the system prompt in `config.py`, and gives this example:

```text
Never draft an email to a board member directly — all board comms go through the GC's assistant. If asked to email the board, draft it but flag the routing.
```

The rule has two parts. It forbids drafting an email directly to a board member, because board communications go through the GC's assistant. It also covers the case where someone asks for a board email anyway: the agent is told to produce the draft but flag the routing. Rerun the agent after adding it.